Guests from Anthropic's customers and partners share the speaking with Anthropic's own staff, namely its researchers and its security and product leaders, in a series of live briefings on running Claude safely at enterprise scale. In Anthropic's words, this lineup is made up of "the people who do the work." The webinar series they speak in is "Claude in Production: Executive Briefings."